**Q: My JSON replies run about 1,000 tokens. Can I set the token cap just above that and use a short idle timeout on the stream?**

Both settings need more room when you use structured outputs, the Claude API feature that holds a reply to a JSON schema. This advice comes up in handling schema mismatches on Claude Opus 5.6 and Claude Sonnet 5.6.

Output that isn't returned to you can still count toward `max_tokens`, so allow about twice the expected output. For a 1,000-token reply, that means about 2,000.

Idle timeouts need slack because structured outputs stream in larger pieces, and during a long pause the pings can be 30 seconds apart. A client that gives up after a shorter silence can drop a stream that is still working.